**Receiving a thread turn as a stream**

To read Claude's reply as it arrives while using message threads, a Messages API beta in which later turns send only new messages, stream the turn through the SDK thread helper. PHP code calls `$thread->sendStream(...)`, Java calls `thread.sendStreaming(...)`, and Go passes a context and params to `thread.SendStreaming(ctx, params)`. Python, TypeScript and Ruby share `thread.stream(...)`. In C#, nothing is sent until your code starts to read the stream that `thread.SendStreaming(...)` provides. The helper adds the `message-threads-2026-08-12` beta header for you.